**Wiring up sign-in without widening the allowlist**

Jonas develops internal tools for a media agency whose OAuth server sits behind a source IP allowlist. He wants Claude to complete sign-in without adding Anthropic's egress ranges to that list.

MCP Tunnels (private beta), which connects Claude to private MCP servers, covers this with split-endpoint OAuth: backend calls use the tunnel, while the browser uses the existing host. First, Jonas adds a route in `mcp-gateway.yaml`, the config of the MCP Gateway that routes requests by subdomain:

```yaml
routes:
  mcp: http://your-mcp-server:8080
  auth: http://your-auth-server:8080
```

Next, the auth server's `/.well-known/oauth-authorization-server` must return this, with only `authorization_endpoint` on the allowlisted hostname:

```json
{
  "issuer": "https://auth.<tunnel-id>.tunnel.anthropic.com",
  "authorization_endpoint": "https://<your-allowlisted-host>/authorize",
  "token_endpoint": "https://auth.<tunnel-id>.tunnel.anthropic.com/token",
  "registration_endpoint": "https://auth.<tunnel-id>.tunnel.anthropic.com/register",
  "code_challenge_methods_supported": ["S256"]
}
```

Finally, the MCP server's `/.well-known/oauth-protected-resource` points at the tunnel issuer:

```json
{
  "resource": "https://mcp.<tunnel-id>.tunnel.anthropic.com",
  "authorization_servers": [
    "https://auth.<tunnel-id>.tunnel.anthropic.com"
  ]
}
```